# Worked Example: Reading a Claude Code Stop Hook Payload

When the main Claude Code agent finishes responding, a `Stop` hook receives the common input fields plus four of its own. This excerpt shows those four alongside the event name:

```json
{
  "hook_event_name": "Stop",
  "stop_hook_active": true,
  "last_assistant_message": "I've completed the refactoring. Here's a summary...",
  "background_tasks": [
    {
      "id": "task-001",
      "type": "shell",
      "status": "running",
      "description": "tail logs",
      "command": "tail -f /var/log/syslog"
    }
  ],
  "session_crons": [
    {
      "id": "cron-001",
      "schedule": "0 9 * * 1-5",
      "recurring": true,
      "prompt": "check the build"
    }
  ]
}
```

**The task.** One entry in `background_tasks` means one in-flight task, described by `id`, `type`, `status`, and `description`. Here `type` is `shell`. Other labels include `subagent`, `monitor`, `workflow`, `teammate`, `cloud session`, and `MCP task`, and an unrecognized type appears as its raw discriminant. A `description` longer than 1000 characters is clipped with a `… [+N chars]` marker inside the string.

**The extra field.** `command` appears because this is a `shell` task. A `monitor` task that runs a command has it too, and it's capped at 1000 characters. A `subagent` task would carry `agent_type`, a `workflow` task would carry `name`, and `monitor` or `MCP task` entries are the only ones with `server` and `tool`, the MCP server and tool names.

**The cron.** Each `session_crons` entry is a session-scoped scheduled wakeup that came from `CronCreate`, `ScheduleWakeup`, or `/loop`. This one has the cron expression `0 9 * * 1-5` in `schedule`, and `recurring: true` means it re-fires on every match. A one-shot wakeup would show `false`. The `prompt`, `check the build`, is submitted when the cron fires and has the same 1000-character cap and marker.